"Delete file" is the destructive operation in the chat Files resource of the Claude Compliance API:

```
DELETE /v1/compliance/apps/chats/files/{claude_file_id}
```

It removes the one file named by `claude_file_id`, and the removal is permanent. Anthropic's API reference warns that the operation cannot be undone. The response is a `FileDeleteResponse` object that carries the ID of the deleted file.